**I've tuned /pipeline-review in Claude Cowork until it works the way I want. My reps all report differently, though. Can they use my version?**

Yes, share the customized skill with them. Once you've edited `/pipeline-review`, the pipeline health skill from the Sales plugin for Claude Cowork, it carries three things of yours: the stage criteria, the thresholds for calling a deal at risk, and the review doc format. When teammates run your shared version, each rep scores their own pipeline by the same method. The team meeting then works from one consistent doc per rep, which addresses the mismatch in how your reps report.